Nicole Hedley is an experienced engineer who founded Headstart in December 2022. According to Anthropic's case study on the company, she recognized that traditional development incentives and timelines didn't align with new AI capabilities, and she saw an opportunity to radically accelerate software development using AI. Headstart helps companies implement AI effectively to speed up their development process.